Her script has told Anthropic about a new Amazon S3 bucket, and now a developer at a recycling hauler is searching for a call that returns the file for creating it. She isn't finding one.

With customer-owned storage for Enterprise Frontier Safeguards (EFS, in beta), the Admin API can register, check, and attach the bucket that holds Sealed Safety Data, but the setup file and its commands come from the Claude Console, with her values filled in. An Organization Admin fetches them:

1. Open the Data retention page (https://platform.claude.com/data-controls/retention) and select **Organization** at the top.
2. Click **Finish setup** beside the registered bucket.
3. Stop at **Create in AWS**.

She can run the file, or she can create the same resources some other way, provided they match the file.